**`StrictHostKeyChecking yes` and Claude Desktop host key errors**

`StrictHostKeyChecking yes` changes how to fix "SSH host key verification failed" when Claude Desktop connects with the device's OpenSSH client. If the option applies to the host, a connection from a terminal doesn't record the host's key. There are two alternatives. Check the key and add it to the system-wide `known_hosts` file, or give the host a certificate from your host certificate authority.